**Q: Visual supports are presumably just a K–2 thing in Anthropic's science lesson-planning guidance?**

No, the requirement covers all lessons. The science reference of the `k12-lesson-plan-creation` skill, in Anthropic's anthropics/k12-teacher-skills repository, tells Claude to include at least one visual scaffold in every science lesson, whatever the grade band. The scaffold must come with a teacher-facing rationale that justifies the choice, so a high school plan needs one as much as a kindergarten plan does. A second rule also applies to all science lessons: both the overall timing and the timing of each section must be realistic, and Claude is told not to overload the lesson.